**A rejected token during a Remote Control reconnect**

Two failures in a row can end a Remote Control connection in Claude Code. First, claude.ai rejects the saved login token as Claude Code is reconnecting. Second, the refresh of that token yields no replacement. With no accepted login to renew the connection's credentials, Claude Code stops Remote Control, and getting it back takes `/login` followed by `/remote-control`. From v2.1.224 on, the transcript line for this case reads `Remote Control disconnected — OAuth token refresh failed — run /login to re-authenticate`.